To trace how an organization's IP allowlist has changed, query the Compliance API activity feed with `GET /v1/compliance/activities`. Adding an IP range to the allowlist is logged as `org_ip_restriction_created`. Removing a range is logged as `org_ip_restriction_deleted`. Modifications, such as editing a range, switching a range on or off, or turning the whole allowlist on or off, are logged as `org_ip_restriction_updated`.